Porting the webhook-driven poller settings for self-hosted Claude Managed Agents from Python to Go changes how each value is written. Python's `block_ms=None` (non-blocking) becomes `BlockMs: param.Null[int64]()`. The reclaim window `reclaim_older_than_ms=2000` becomes `ReclaimOlderThanMs: param.NewOpt[int64](2000)`. `drain=True` is a plain `Drain: true`, while `auto_stop=False` needs a wrapper: `AutoStop: param.NewOpt(false)`. Together with `EnvironmentID` and `EnvironmentKey`, these fields form an `environments.WorkPollerOptions` value, the last argument of `environments.NewWorkPoller(ctx, client, ...)`.